`Requests` on `BatchCreateParams` holds entries that each consist of two parts in the Anthropic C# SDK for the Claude Message Batches API. `CustomID` is a string label for the request, such as `"req-1"`. `Params` contains the message parameters, including `Model`, `MaxTokens` and `Messages`. A single entry is written like this:

```csharp
new()
{
    CustomID = "req-1",
    Params = new()
    {
        Model = "claude-opus-5-6",
        MaxTokens = 1024,
        Messages = [new UserMessageParam { Content = "Hello" }],
    },
},
```